A contractor named Tomasz is sketching an integration for a dental clinic's Zoom chat on a whiteboard. He needs to label two things on the diagram: how the app signs in and which address it calls. He suspects that the two depend on each other.

They do. The Team Chat API Selection Guide in the Zoom Plugin for Claude describes two integration types for Zoom Team Chat, each a fixed chain of API, authentication and endpoint:

- **User type**: Team Chat API, User OAuth, `/v2/chat/users/...`
- **Bot type**: Chatbot API, Client Credentials, `/v2/im/chat/messages`

If the clinic wants messages to come from a staff member, Tomasz follows the first chain from start to finish. If they should come from a bot, he follows the second. The guide asks for this decision to be made before any code is written.